**How Rocket worked out its model routing, step by step**

Rocket, a website generator built on Claude, assigns different tasks to different Claude models. Anthropic's case study records the method behind those assignments.

1. **Compare models in chat.** The work began on Claude's chat interface. CEO Vishal Virani ran the same basic prompt across models and looked at the output. He said this taught him which model fit which kind of query and when to use deep thinking mode or turn it off.

2. **Move to the API and measure.** The team built an internal evaluation tool. Engineers use it to run permutation combinations of model settings, score the results side by side and vet code quality.

3. **Make the choice for the user.** Rocket does not offer users a model picker. Virani said that giving users the choice would increase cost, so the company combines multiple models for different purposes to optimize cost and speed. Co-founder and COO Deepak Dhanak said, "After thousands of experiments, we decided to be a deterministic platform and have an opinion about which model to use and when."

4. **Put the decisions ahead of code generation.** A seven-layer decision-making architecture handles each prompt first. It settles the model, whether extended thinking is enabled, the design context, the content decisions and the structure of the final code generation.

5. **Divide the tasks.** The case study listed this split:

| Model | Role at Rocket |
|---|---|
| Claude Opus 4.6 | Deep research and strategic decisions on site architecture and user flows |
| Claude Sonnet 4.5 | Generating production-ready HTML, CSS and JavaScript |
| Claude Haiku 4.5 | Speed- and cost-optimized tasks where lighter processing suffices |